**When is a trailing `*` in `subject_prefix` justified for GitHub Actions?**

Only when a single Anthropic federation rule must cover more than one event type from the same repository. The end of GitHub's `sub` claim changes with the trigger, varying among `ref:...`, `environment:...` and `pull_request`, so one exact subject can't describe them all. In that case use `repo:your-org/your-repo:*` and pair it with a `claims.ref` constraint in the rule's `match` object:

```json
{
  "subject_prefix": "repo:your-org/your-repo:*",
  "audience": "https://api.anthropic.com",
  "claims": {
    "repository_owner": "your-org",
    "ref": "refs/heads/main"
  }
}
```

Otherwise, keep the Workload Identity Federation rule as specific as the workload allows. If only pushes to main call the Claude API, use `repo:your-org/your-repo:ref:refs/heads/main`.